**Before-and-after checklist for an interactive Claude Admin API session**

Use this checklist when you sign in with the `ant` CLI to get an access token with the `org:admin` scope.

*Before you start*

- Install the latest version of the `ant` CLI.
- Open a shell that you reserve for administration, because the commands below change environment variables.
- Remember the reach of this sign-in. A usual sign-in works in one workspace, and an admin sign-in can change things across the organization.

*Sign in*

```bash
ant profile list
unset ANTHROPIC_API_KEY
ant auth login --profile admin --admin
export ANTHROPIC_AUTH_TOKEN=$(ant auth print-credentials \
  --profile admin --access-token)
```

- Write down the profile that the first command marks with an asterisk. That is the active profile.
- Expect the login to make `admin` the active profile everywhere, including your other shells. Clients there that use the active profile can run as an admin until you switch back.

*When you finish*

- With another profile available, reactivate the one you wrote down. For `default`, the command is `ant profile activate default`.
- With no other profile, run `ant auth logout --all`. It revokes the tokens on the server and removes every profile and credential.
- After switching back, decide whether your next admin session needs the stored credential, which is still on disk. If it doesn't, run `ant auth logout --profile` with the profile's name, such as `admin`, to revoke its tokens on the server and delete it.
- Close the shell. To keep it open instead, unset `ANTHROPIC_AUTH_TOKEN` and set `ANTHROPIC_API_KEY` again if you use one. The variable changes never left this shell.